**`CLAUDE_EFFORT`**

`CLAUDE_EFFORT` is an environment variable that Claude Code sets automatically in Bash tool subprocesses and hook commands. It holds the effort level setting as of the moment the subprocess starts: `low`, `medium`, `high`, `xhigh`, or `max`. The value matches the `effort.level` field that Claude Code passes to hooks.

```bash
echo $CLAUDE_EFFORT
```

Run through the Bash tool, this command prints the level. Claude Code sets the variable only when the current model supports the effort parameter.